**A published Claude Code plugin adds nothing to the `/` menu**

Dmitri writes technical documentation and installed a plugin that another team published. He expected new entries when he typed `/` in Claude Code. The plugin loaded without any error, but the menu looks the same as before, and he is about to report a bug.

He should first find out whether the plugin ships any skills at all. In a Claude Code session, he runs `/plugin`, opens **Installed**, and opens the plugin's details pane. That pane lists what the plugin contains. If no skills are listed there, the plugin has none to offer when he types `/`, so the unchanged menu is expected.

This check applies to a plugin that someone else published and that loads with no error. Missing skills in a plugin you are building yourself call for a different next step.